Runners using a marathon-coaching app keep asking about races and gear from spring 2026, and the answers come back thin. The app is built on Claude Fable 5, whose reliable knowledge cutoff, the date through which its knowledge is most extensive and reliable, is January 2026. The founder would also like to spend less.

Claude Fable 5.2, the current Fable model, addresses both wishes, and developers on the legacy Claude Fable 5 should consider migrating to it.

| | Claude Fable 5 | Claude Fable 5.2 |
| :-- | :-- | :-- |
| Input / output per million tokens | $10 / $50 | $8 / $40 |
| Reliable knowledge cutoff | January 2026 | June 2026 |

Four specifications match on both models: a 1M-token context window, 128K max output, adaptive thinking that is always on, and a default effort of `high`. Anthropic's migration guide covers what does change between them.